A replacement feature named in the migration path of a Model Context Protocol (MCP) deprecation SEP (Specification Enhancement Proposal) must meet a timing condition: it has to be Active in the specification revision in which the deprecation takes effect. The replacement does not need to arrive in an earlier revision, since it and the deprecation may land in the same one.